"Clicks or code?" asks a developer at an escape-room chain who needs GitHub Actions to reach the Claude API with short-lived credentials. He would like a guided screen today, while his colleague prefers sending the configuration programmatically.

Workload Identity Federation (WIF) supports both routes for creating the Anthropic resources.

**Claude Console wizard**

1. Open the Workload identity page at `platform.claude.com/keys/workload-identity`.
2. Click **Connect workload**.
3. Select the **GitHub Actions** tile.

The wizard then walks through registering the issuer, creating a service account and creating a federation rule, which decides the runs that can authenticate.

**Admin API**

The colleague sends the issuer and rule values to the Admin API instead.

Those values are the same on either route. The issuer URL, for instance, is `https://token.actions.githubusercontent.com` in discovery mode, and the rule still carries fields like `subject_prefix` and `audience`, whether typed into the wizard or submitted through the API.